The engineering lead at a small logistics firm read that an older Claude model was leaving a menu and needed to know whether her staff and her software could keep using it. Her company had a Team plan, her developers worked in Claude Code, and a shipment-sorting script called Claude Haiku 4.5 through the API.

All three uses were outside the change. Anthropic's Oct 29, 2026 changelog entry removed Haiku 4.5 from the model selector, the menu for picking a model, for Free, Pro, and Max users, with Claude Haiku 5.5 replacing it there. The same entry said Haiku 4.5 was still available in Claude Code, on Team and Enterprise plans, and on the Claude Platform API. As of that date, her Team plan colleagues, her developers in Claude Code, and her script each still had access to Haiku 4.5.